**Connect a gateway** is the button in Claude Tag admin settings that starts registration of a custom gateway, such as the sample in the GitHub repository anthropics/claude-tag-wif-gateway-sample. It sits in the **Gateways** section under **Federated cloud access**, at `claude.ai/admin-settings/claude-tag`. After clicking it, an admin enters the gateway's address in **Gateway address**, selects the checkbox **This gateway checks that each token's subject belongs to your organization**, and clicks **Run check and connect**. That checkbox is meant only for a gateway that rejects every token subject outside the organization.